**Which stage covers a released MCP feature that is not in the core specification?**

Some Model Context Protocol functionality has been released and is maintained, yet stays separate from the core specification. The lifecycle calls this stage Stable, and such a feature is a Stable extension. The definition comes from SEP-3392, titled Extension Lifecycle, a Process SEP created on 2026-09-25 that has reached Final status. Deprecation and promotion into the core protocol (called Core) are the two exits available from this stage.